**Memo to whoever owns the deployment config: our Bedrock workers need a region**

We are moving the workers to version 1.x of the `anthropic` Python SDK, and one change depends on your files more than on our code.

The workers reach Claude on Amazon Bedrock through `AnthropicBedrock()` and `AsyncAnthropicBedrock()`. On 0.x, a client with no configured region issued a warning and carried on in `us-east-1`. That fallback has been removed. On 1.x the constructor raises `ValueError`, so a worker without a region fails the moment it builds its client.

The SDK looks for a region in this sequence:

1. the `aws_region=` argument in code;
2. the `AWS_REGION` / `AWS_DEFAULT_REGION` environment variables;
3. the region configured for the boto3 session / `aws_profile`.

Several of our call sites pass no `aws_region=`. They need no edit wherever the environment already provides a region through the second or third source. Please check the env files, Dockerfiles, deployment manifests and AWS profile config, and tell us which environments set one.

For an environment that sets nothing, there are two fixes. You can define `AWS_REGION`, or we can pass the value in code:

```python
client = AnthropicBedrock(aws_region=region)  # region: the value you confirm
```

Either way we need the real region from you, because we will not guess one. We will write `"us-east-1"` only for a worker that you confirm was actually running on the old implicit default. Until then, each unclear call site stays on our list as needing `aws_region=` or `AWS_REGION`.